Twenty-four tools appear in the Claude marketplace listing for one plugin that works with docs and tables. The list opens with three general ones, `tool_guide`, `name_match` and `url_convert`, and the other 21 cover documents, pages, content and tables. That tool set belongs to the Superhuman Docs plugin for Claude.